**What a service account lookup returns**

A successful GET request to `/v1/organizations/service_accounts/{service_account_id}` in the Claude API produces a single object describing the service account that was asked for. A service account is an organization's named non-human identity, a pure identity made of a name and an organization, with authorization held by the federation rules that reference it. The return type of this beta endpoint, Get Service Account, is named `BetaServiceAccount`.